An upgraded project has more than one ID, so a Claude Platform usage or cost report limited to that project needs an entry for every one of them. For any project, the ID can be copied from a report row, where the field is `claude_project_id` (`claudeProjectId` in Java, `claudeProjectID` in PHP, `ClaudeProjectID` in C# and Go). The IDs go into `claude_project_ids[]`, the Usage and Cost Analytics API filter that restricts the report to the listed projects. Project reporting is in beta (`analytics-usage-cost-2026-08-24`).